# Design note: syncing Claude Tag Bundle repositories from an internal source of truth

**Goal.** A scheduled job keeps each Claude Tag Bundle's GitHub grants in line with a configuration file. It calls the Claude API's beta endpoint Update Bundle Repositories (`POST /v1/organizations/claude_tag/bundles/{bundle_id}/repositories`), sending the write list as `repositories` and the read-only list as `read_only_repositories`. Four behaviors of the endpoint shape the design.

**Some Bundles are out of scope.** Certain Bundles are managed in claude.ai, and an update of one returns HTTP 400. The job keeps those Bundles out of its configuration and does not retry them.

**The last writer decides.** Of two updates to the same Bundle, the later one wins. The job therefore runs as a single writer per Bundle. Two instances with different configuration would leave the Bundle with whatever the later request sent.

**The lists do not show everything.** Access that a read of the Bundle's repositories does not return survives an update untouched, so a sync does not prove that the configuration file describes all of the Bundle's access. One case does change that hidden access: adding an `owner/*` entry removes access to a repository that Claude's GitHub App no longer reaches in that GitHub organization. The job flags newly added `owner/*` entries for review before it sends them.

**Size is capped on additions.** When an update adds an entry, a list may have at most 1,000 distinct entries. If the request or the Bundle would hold more than the limit, the endpoint returns 400 with the error code `repository_limit_exceeded`. The job counts distinct entries in each list before sending, ignoring letter case as the endpoint does, and stops with an alert when an addition would pass 1,000.